An agent that coordinates a multiday project has to hold on to its instructions throughout, keep several subagents working in parallel, and stay in contact with peer agents and with subagents that run for a long time. These abilities are called long-horizon autonomy and delegation. Both are improved in Claude Fable 5 relative to Claude Opus 4.8, with significantly greater dependability at dispatching and sustaining parallel subagents.